**Decision guide: should you take AI Fluency for Scientists (beta)?**

These questions help to decide whether this Claude Academy course fits your situation. Its purpose is to teach an AI-fluent approach to scientific work.

**Do you work in the life sciences?** The course is written for working life scientists of three kinds: bench, computational and clinical.

**Are you new to AI?** That is no obstacle, because the course needs no AI experience.

**How much time can you give it?** The 40 lessons add up to roughly 3 hours. Each one runs from 2 to 7 minutes, and most are exercises that you carry out in Claude.

**Do you need a badge?** This course does not issue a completion badge.

**Have you decided what an AI may see?** The course starts with groundwork. Its advice is to plan how you will collaborate with an AI, and to settle what data you feel comfortable sharing, before you give it your work. You finish that part with an understanding of different approaches to collaboration and with rules for what you want to share.

**Do you want time savings beyond a chat?** In a chat you direct every step, so the AI saves you time only while you are present. The part of the course on working agentically covers handing over a whole workflow and knowing whether to trust the result. It leaves you with a tested skill that does part of your work the way you would, and an agent that reports on your field every week.